An engineer on a desktop note-taking app writes code to unpack compact one-bit vectors from Voyage AI, the embeddings provider her team uses alongside Claude (Anthropic offers no embedding model). The same eight values show up as 77 in one format and -51 in another, and she assumes a bug.

Both are correct. In Voyage AI binary quantization, selected with `output_dtype` on supported models, values less than or equal to zero become 0 and positive values become 1. Eight bits are packed into one integer, with the leftmost bit most significant.

Take -0.03955078, 0.006214142, -0.07446289, -0.039001465, 0.0046463013, 0.00030612946, -0.08496094, and 0.03994751. They give 01001101. With `ubinary`, that converts directly to the `uint8` value 77. With `binary`, the offset binary method gives the `int8` value 77 - 128 = -51. Adding 128 to a `binary` integer recovers the unsigned value for unpacking.